A hotel group's concierge service has a PHP web front end and a C# back end, and both can move a guest's chat from Claude Fable 5.2 to another model. The team wants a dashboard that counts how often reasoning gets lost in those moves, yet the requests simply succeed.

On a model switch, the Claude API drops thinking blocks that the new model can't read, without an error. To see them, the team sends the `thinking-binding-controls-2026-08-01` beta header. The response then lists each dropped block in `input_transformations`.

The field's name varies by SDK language:

| Language | Name |
| --- | --- |
| Java, PHP | `inputTransformations` |
| C#, Go | `InputTransformations` |

The PHP code therefore reads `inputTransformations` and the C# code reads `InputTransformations`, and each reports the number of entries to the dashboard. Both services need to send the beta header.